The tool type `code_execution_20260120` names a version of the Claude API's code execution tool. As reported on June 18, 2026, it added REPL (read-eval-print loop) state persistence and was the minimum version for programmatic tool calling. Adoption meant setting the tool's `type` field to that string, and no beta header was required. The relevant field in the tool definition looked like this:

```json
"type": "code_execution_20260120"
```